**Q: I assume the commercial-legal cold-start interview just takes my word for what our playbook says. Is that how it works?**

Not entirely. The cold-start-interview skill in Anthropic's claude-for-legal repository also has Claude check the paper record. It asks for seed documents, including your recent signed agreements, and tells Claude to read them and extract the team's actual playbook positions. Claude is then instructed to note deltas, meaning the differences between the positions the team states and what was signed. If you describe one position in the interview and the signed contracts show another, the skill wants that gap noted.